**Besides searching policies, can the CMS Coverage connector tell Claude who my Medicare contractor is or what changed recently?**

Yes, the connector includes helper tools for both jobs and for one more. `get_contractors` identifies Medicare Administrative Contractors (MACs) by region, which matters because regional coverage policies are organized by MAC. `whats_new_national` and `whats_new_local` monitor recent policy changes. `sad_exclusion_list` checks self-administered drug exclusions.

You can ask in ordinary language, for instance "Show me recent LCD updates for my Medicare contractor", where LCD means Local Coverage Determination. One caution about drugs: the exclusion check does not make this a Part D tool. The connector is limited to Medicare Part B and has no Part D prescription drug formularies.